**Which streams can my wrapper safely redirect or close on a self-hosted Claude Code runner?**

You can redirect stdout of the child, the Claude Code process your wrapper script launches. Leave stdin and file descriptor 3 alone. In Claude Code self-hosted environments (public beta on Team and Enterprise plans), the child's stdin is the runner's control channel, carrying token rotations and session-end signals. The runner also opens a pipe on descriptor 3 and reads the child's activity signals from it to drive idle and startup timeouts, so never close or reuse that descriptor. This line preserves both:

```bash
exec "$CLAUDE_RUNNER_CLAUDE_BIN" "$@"
```

Keep stderr attached too, and on runners at v2.1.309 or later, don't close or reuse descriptors 4 and 5.